An approval-gated sandbox path in Claude Code v2.1.354 or later can be tuned in three ways. To gate writes alone, set `access` to `"write"`. To explain the request in the permission prompt, supply `reason`, though project and local settings ignore it. To take away the option of saving the approval for later sessions, set `yesLasts` to `"session"`. All three are optional and sit beside `path` in the object form of a `sandbox.filesystem.ask` entry, and a bare path string is valid too.